The OneSignal MCP server, listed in the Claude marketplace as a Model Context Protocol connector to OneSignal's customer engagement platform, has tools for sending volume, email and provider metrics. They include:

- `check_send_volume`
- `get_active_warm_up_schedules`
- `get_email_domains`
- `get_email_reputation`
- `get_provider_metrics`
- `get_provider_metrics_timeseries`

Five of these six names begin with `get`, and `check_send_volume` is the exception.